A legal operations specialist notices that a matter she believed settled still appears as open in her boss's weekly rollup, and she wants to know which file to correct.

The `/portfolio-status` skill in the litigation-legal plugin (Anthropic's claude-for-legal repository) reads two files. The first is the matter log, which the skill treats as its source of truth:

```
~/.claude/plugins/config/claude-for-legal/litigation-legal/matters/_log.yaml
```

Counts, deadlines and flags in the rollup come from parsing that log, so her fix belongs there. The second file is the plugin's configuration:

```
~/.claude/plugins/config/claude-for-legal/litigation-legal/CLAUDE.md
```

It holds the risk calibration, which defines how to read the `risk:` field and is needed to interpret the risk and materiality fields correctly. The skill loads `CLAUDE.md` as its first step and parses `_log.yaml` afterwards. Once the log shows `status: closed` for the matter, the default rollup leaves it out.